# Self video and remote video compared in the Zoom Video SDK Windows example

`VideoCanvasManager`, the C++ class in the Zoom plugin's Windows video-rendering example, handles the local user's video differently from other participants' video. Both are drawn by subscribing a canvas (an `IZoomVideoSDKCanvas`) to a child window, but the surrounding logic differs at each stage.

**Finding the user.** `SubscribeToSelf()` takes no argument. It asks `m_sdk->getSessionInfo()` for the session and `session->getMyself()` for the user, and a null from either call ends the function. `SubscribeToUser()` is handed its `IZoomVideoSDKUser*` and returns if it is null.

**Repeat calls.** For self video, a window is created only when none exists; the function still subscribes the canvas and calls `UpdateLayout()`. For a remote user, an existing entry in the `m_userWindows` map stops the call altogether.

**Video status.** Only the remote path checks it. `user->GetVideoPipe()` supplies an `IZoomVideoSDKRawDataPipe*`, and the subscription is skipped unless `getVideoStatus().isOn` is true.

**Grid position.** The self window is placed first and so occupies the top-left cell, with remote windows after it. All of them use the same arithmetic, `row = index / cols` and `col = index % cols`, applied through `SetWindowPos` with `SWP_NOZORDER`.

**Teardown.** `UnsubscribeAll()` deals with self video first: it unsubscribes, destroys the window, and sets `m_selfVideoWindow` and `m_selfCanvas` to `nullptr`. Remote users are handled in bulk. Every remote canvas receives `unSubscribeWithView`, then all remote windows are destroyed, and finally `m_userCanvases` and `m_userWindows` are cleared.